A developer writing a homework feedback tool has been adding phrases like "spend extra care on this one" to prompts, hoping to change how much work Claude puts in. The Claude Messages API has a request parameter for this. Effort sets how many tokens Claude spends on a response, and it goes inside `output_config` as the `effort` key.

In the Python SDK, a request to `claude-opus-5-6` at the `high` level looks like this:

```python
client = anthropic.Anthropic()

prompt = "Give feedback on this essay opening: Cities need more trees."

response = client.messages.create(
    model="claude-opus-5-6",
    max_tokens=16000,
    output_config={"effort": "high"},
    messages=[{"role": "user", "content": prompt}],
)
```

The `output_config` parameter sits beside `model`, `max_tokens` and `messages` in the call. To try another level, the developer changes only the string value, for example to `"medium"`, provided that the chosen model supports that level.